**Parent organizations in Claude single sign-on**

Single sign-on (SSO) for Claude and Claude Console is built around an entity called the parent organization. It stores SSO settings, and several Claude or Console organizations can share them. A company with both a Claude Team or Enterprise plan and a Console organization can link the two to one parent, so that both use the same domain verification and SSO configuration.

Whether a parent exists by default depends on the plan. An Enterprise plan receives one automatically when the organization is set up. A Team plan receives one the first time someone starts domain setup, and this happens even if SSO is never turned on. Both plans can therefore go straight to SSO setup. A Claude Console organization is the exception, because no parent is created for it automatically.

Domain verification comes before any SSO configuration. Verification happens at the level of the parent organization, and it is exclusive: after a domain is verified, no other parent organization can claim it. Once an organization's domains are verified, owners also see a **Restrict organization creation** toggle under Security on the Organization and access page. With the toggle on, users can't create new Claude or Console organizations, personal accounts included, using any of the verified domains.

The parent's scope is limited to identity and access, meaning domain verification, SSO configuration and user provisioning. Billing, invoicing and usage tracking remain with each individual organization, and parent relationships do not affect them.